**Q: We point Claude Desktop at Amazon Bedrock through a VPC endpoint. My understanding is that setting a base URL disables tool search. Correct?**

Not for your setup, as of Claude Desktop v19.56994.1 (December 22, 2026). For third-party deployments, that release changed Amazon Bedrock and Vertex AI configurations whose base URL is at Amazon's or Google's own host, such as a VPC endpoint. Claude Code's tool search and other experimental betas were turned on there, the same as without a base URL. On Bedrock, the change also shortens long pauses.

If you don't want tool search and those experimental betas, set `toolSearchEnabled` to `false`.